**Q: As someone who has run plenty of model comparisons, I want specifics. Where did Claude Sonnet 4 stand out for CRED?**

Anthropic's customer story on CRED names two areas. One was decomposition: Claude Sonnet 4's ability to break complex problems down into actionable steps proved essential for CRED's workflows. The other was iterative development, where the story says Claude Sonnet 4 outperformed other models, particularly in the Build-Test-Fix loop, the repeated cycle of building code, testing it and fixing what fails. According to the story, this ensured greater accuracy and reliability. Both factors were critical for CRED because it is a fintech platform that handles sensitive financial data.